**Q: Before I try srt's experimental MXC backend on Windows, what actually works?**

The README of the Anthropic Sandbox Runtime (srt) lists these as working under `windows.backend: 'mxc'`:

- The network fence holds, so only the proxy is reachable.
- Reads work everywhere on the system drive except the deny-list.
- Writes work only inside `allowWrite` and the host's temp folder, the latter by its full path.
- `allowRead` and `allowWrite` can be set per command.
- Credential masking covers environment variables.
- Everyday tools such as cmd, PowerShell, git, node and whoami run.

Masking of environment variables should not be confused with masking of request headers. The latter is unavailable on this backend because it refuses `network.tlsTerminate`.